# How to set up and staff a team with the Zoom Contact Center API

These steps use the paths listed in the Contact Center endpoint inventory of the Zoom plugin for Claude. Prefix each path with `https://api.zoom.us/v2`. Operation IDs appear in parentheses. Scopes are defined per operation, so check the Zoom API Hub operation page for the exact scopes before implementing a call.

1. **See what exists.** GET `/contact_center/teams` lists teams (`listTeams`), and GET `/contact_center/users` lists user profiles (`users`).
2. **Create the team.** Send POST `/contact_center/teams` (`CreateTeam`). Afterwards, `/contact_center/teams/{teamId}` accepts GET to read the team (`getTeamDetail`), PATCH to update it (`Updateateam`) and DELETE to delete it (`deleteTeam`).
3. **Create any missing profile.** POST `/contact_center/users` creates one user profile (`createUser`). To inspect, correct or remove it, use GET, PATCH or DELETE on `/contact_center/users/{userId}` (`userGet`, `userUpdate`, `userDelete`).
4. **Add agents.** POST `/contact_center/teams/{teamId}/agents` assigns them (`assignTeamAgents`). GET on the same path lists them (`listTeamAgents`), and DELETE unassigns them (`unassignTeamAgents`).
5. **Add supervisors.** The path `/contact_center/teams/{teamId}/supervisors` works the same way, with POST (`assignTeamSupervisors`), GET (`listTeamSupervisors`) and DELETE (`unassignTeamSupervisors`).
6. **Place the team among its parents and children.** PATCH `/contact_center/teams/{teamId}/move` moves a team (`moveTeam`). To check the relationships, call GET `/contact_center/teams/{teamId}/parents` for its parent teams (`getTeamParentTeams`) and GET `/contact_center/teams/{teamId}/children` for its child teams (`getTeamChildTeams`).

The calls that create, staff and move a team are these:

```
POST  /contact_center/teams
POST  /contact_center/teams/{teamId}/agents
POST  /contact_center/teams/{teamId}/supervisors
PATCH /contact_center/teams/{teamId}/move
```